**I'm new to building MCP servers. If I advertise the Skills extension, what have I promised to implement?**

A server implementing the MCP Skills extension (`io.modelcontextprotocol/skills`) MUST serve valid Agent Skills and implement the methods it declares, including base Resources support. That means `skills/list` and `skills/get`, with skill files served through `resources/read`. The declaration goes in `server/discover` (shown for protocol revision `2026-07-28` or later):

```json
{
  "capabilities": {
    "resources": {},
    "extensions": {
      "io.modelcontextprotocol/skills": {
        "directoryRead": true
      }
    }
  }
}
```

The `directoryRead` setting is optional, defaults to `false`, and signals support for `resources/directory/read`. Once you set `directoryRead: true`, your server MUST support every directory in the skill namespaces it serves, so covering only a few folders isn't enough.